**`request_counts` on a Claude message batch**

`request_counts` is an object on a batch from Anthropic's Message Batches API that tallies the batch's requests by state. As used in the Claude Cookbook's Python batch processing tutorial (October 8, 2024), it has five fields: `succeeded`, `errored`, `processing`, `canceled` and `expired`. In the tutorial's run, a finished batch of four questions showed 4 succeeded and 0 in each of the other four states.

```python
import anthropic

client = anthropic.Anthropic()
batch_result = client.beta.messages.batches.retrieve("msgbatch_01GgqTz9XzriGNHzTSGZsJJ8")
print(f" Succeeded: {batch_result.request_counts.succeeded}")
print(f" Errored: {batch_result.request_counts.errored}")
print(f" Processing: {batch_result.request_counts.processing}")
print(f" Canceled: {batch_result.request_counts.canceled}")
print(f" Expired: {batch_result.request_counts.expired}")
```